**Taking a workspace off runners that only part of the team may use**

When a Slack workspace or channel runs its Claude Tag sessions on self-hosted runners limited to certain members, a script can't relocate it. The same is true in the other direction, for a level that should start using those runners. An organization owner has to make the change in claude.ai, because the Claude Tag API (beta header `experimental-claude-tag-2026-10-21`, Claude Enterprise only) has no way to do it. A pool with this kind of membership limit is called a restricted pool.